A marketing agency generates machine identities for its Claude integrations from project titles in a spreadsheet, such as `Spring_Campaign Bot`. Two projects even share a title.

Names like these break the naming constraints for Workload Identity Federation (WIF) resources in the Claude Admin API. The constraints cover service accounts (non-human identities), federation issuers (registered OIDC identity providers) and federation rules (bindings between the two). A name must match `^[a-z0-9-]+$`, which permits only lowercase letters, digits and hyphens. It must be 1 to 255 characters long, and it must be unique within the organization for its resource type. The agency's script should turn the title into something like `spring-campaign-bot` and give the duplicate a suffix such as `spring-campaign-bot-2`. Because uniqueness applies per resource type, a service account and a rule can carry the same name, while two service accounts cannot.